A `SessionStore` adapter is what the Claude Agent SDK uses to persist session transcripts across hosts. Transcripts otherwise stay on the container's filesystem by default. The adapter does not take care of the rest of an agent's local state: `CLAUDE.md` memory files and other working-directory artifacts need a storage strategy of their own, for example a mounted volume or an object-store sync.